**Getting Console numbers into a spreadsheet**

*I've been retyping figures from the Claude Console charts into our monthly report by hand, which is tedious. Please tell me there's a download.*

There is, on both reporting pages. The Usage page (platform.claude.com/usage) has an export button that downloads a CSV file of the displayed data, so set your Workspace, model, month, and API key selections first. The Cost page (platform.claude.com/cost) has its own export button that downloads a CSV of the cost data. You can use the files for further analysis, for reporting, or for your records. Both pages are visible to the Developer, Billing, and Admin roles.